Calling Claude Fable 5.2 or Claude Mythos 5.2 through Amazon Bedrock has two requirements. First, the model is named by an inference profile ID, for example `global.anthropic.claude-fable-5-2` for Claude Fable 5.2 or `global.anthropic.claude-mythos-5-2` for Claude Mythos 5.2, which only verified organizations can use. Second, the request must go to the `bedrock-runtime` endpoint, since no other Bedrock endpoint has these models.